**Q: My Zoom app is only a Team Chat bot. A bot is backend code, so I need a Server-to-Server app with `account_credentials`, correct?**

Not for a chatbot-only app. The `zoom-oauth` skill in the Zoom plugin for Claude (anthropics/knowledge-work-plugins) recommends Client Authorization when the app is a chatbot only (Team Chat). That use case runs on a General app, and its grant type is `client_credentials`. The skill describes it as a Client Credentials Grant that is chatbot-scoped. The Server-to-Server app type and the `account_credentials` grant belong to Account Authorization, which the skill recommends for backend automation on your own account.